Someone who needs only one or a few S&P Global skills in Claude Desktop can skip installing the whole plugin. The path is Settings, then Capabilities → Skills, then Add, followed by uploading the chosen skill files from the repository; they can be used in sessions as soon as the upload is done. This procedure is given in the S&P Global Plugin's README, which sends Claude Code users to the Claude Code documentation for the equivalent setup.